After finding an unvetted plugin in use, Gareth, the Primary Owner of his company's Claude Enterprise organization, wants every future upload checked for harmful content and isn't sure whether that already happens.

Skill and plugin scanning does this job. It is on by default for Enterprise organizations that hadn't chosen a setting before October 2, 2026, so it may already be active. If it is off, an Owner or Primary Owner can enable it:

1. Open Organization settings > Plugins & skills (claude.ai/admin-settings/skills) and select the "Policy" tab.
2. Turn on **Skill and plugin security scanning**.

After that, each new skill or plugin upload or edit in the organization is scanned automatically, and there is no extra cost. Scanning doesn't apply to organizations with CMEK, ZDR, or HIPAA configurations.